# Code review: changing the executor of a coding agent that uses the Claude advisor tool

This Python pull request touches an agent built on the advisor tool, a beta Messages API feature (header `advisor-tool-2026-03-01`) in which the executor model doing the task consults an advisor model for guidance. The executor, sent as the request's top-level `model`, moves from `claude-sonnet-5-6` to `claude-opus-5-6`. The tool definition is unchanged:

```python
tools = [
    {
        "type": "advisor_20260301",
        "name": "advisor",
        "model": "claude-sonnet-5-6",
    }
]
```

**Blocking.** The old pairing was fine. Claude Sonnet 5.6, the best combination of speed and intelligence, may advise itself, one of ten options alongside Opus 5.6, 5.5 and 5 and the Mythos and Fable 5.2, 5.1 and 5 models. (Sonnet 5.5, Opus 4.8 and Opus 4.7 can't advise Sonnet 5.6.) The new pairing is invalid and will return a `400 invalid_request_error`. Claude Opus 5.6, meant for long-running agentic coding and knowledge work, accepts no Sonnet, Haiku or Opus 4.x advisor.

**Requested change.** Choose one of its nine advisors: `claude-opus-5`, `claude-opus-5-5`, `claude-opus-5-6`, `claude-fable-5`, `claude-mythos-5`, `claude-fable-5-1`, `claude-mythos-5-1`, `claude-fable-5-2` or `claude-mythos-5-2`. For example:

```python
tools = [
    {
        "type": "advisor_20260301",
        "name": "advisor",
        "model": "claude-fable-5-1",
    }
]
```

**Answer to the author's question about `claude-opus-5`.** It is valid despite the lower version number. Opus 5, Opus 5.5, Opus 5.6, Fable 5 and Mythos 5 can each advise any of the others.

**Non-blocking.** Opus 5.5, Opus 5, Fable 5 and Mythos 5 executors accept the identical nine models, so a later switch among those executors needs no edit to the tool definition. All nine also appear among Sonnet 5.6's ten, which keeps a rollback valid.